Shoppers on a used-car marketplace ask the assistant for a vehicle history report, then type a follow-up about trunk space and hear nothing until the report arrives. The developer considered running a second chatbot just to fill the gap.

Claude Managed Agents has a direct answer in async tools. A session without them leaves the agent doing nothing else until its tool calls have results. With them, the agent moves on to other work and can answer the trunk question while the report is still being fetched. They are enabled by passing `async_tools={"type": "enabled"}` when the session is created, on a model that supports them.

There is a price. The client must answer calls differently, so code written for the blocking behavior needs changes, and runtime and token cost can rise. An approval also holds only its own call, not the agent. On Amazon Bedrock and on a self-hosted Claude Managed Agents server, async tools stay off.